**Q: A library I depend on shipped a bug fix to PyPI yesterday. Can Claude Science use it now, or am I stuck for a week?**

You aren't stuck. Some Python installs in Claude Science (beta) hold back PyPI releases younger than seven days, because a fresh release could have been hijacked. You can get past that delay by asking Claude to install the exact version you need without waiting. Name the version in your message, for example: "Install the version released yesterday, this exact version number, without waiting." Do this only when you trust the release, since the seven-day delay exists to protect you from a compromised package.